An accounting-software provider discovers that a client needs a different identity record from the one created at onboarding. The developer plans to create a fresh record and repoint the client's existing Amazon Bedrock project at it.

Enterprise Frontier Safeguards (EFS), which keeps retained Claude prompts and responses in customer-controlled storage, doesn't permit that move. The record is a user profile, which identifies the end customer to Anthropic, and a project that has been linked to one profile can't be transferred to another.

The way through is to run the whole onboarding again with a new profile and a new project: check eligibility, create the profile and wait for approval, create and link the project, save the bucket and key, and enroll the project. This should be rare. An end customer's profile is meant to stay the same, and when a change is unavoidable, it should happen no more than once in any 30-day period.